Network engineer Luis suspects that a new office proxy makes Claude Code wait longer before responses start. He has been holding a stopwatch to the terminal to prove it.

Claude Code v2.1.268 or later measures this in its OpenTelemetry `claude_code.api_request` event. The `ttft_ms` attribute counts milliseconds from the start of the request until the first event of the API's response stream arrives. Luis can compare its distribution before and after the proxy change, and set it against `duration_ms`, the request's duration.

He should label the chart carefully. The name stands for time to first token, but the stream event it measures arrives before the first token does, so `ttft_ms` is not the moment text first appears.